The Claude Office add-in does not necessarily reach users the moment an admin finishes deploying it through the Microsoft 365 Admin Center. According to the claude-for-msft-365-install setup wizard, propagation to users takes up to 24 hours, though it is usually much faster. Once it lands, the add-in appears under **Home → Add-ins** in Excel, Word and PowerPoint.